A single `anthropic-beta` header can enable several Claude betas at once: list the names in that one header with commas between them. Repeating the header once per beta is the form to avoid, since Google Cloud reads only one `anthropic-beta` header and ignores any others, which leaves the betas named in those others unread.

```
anthropic-beta: thinking-binding-controls-2026-08-01,mid-conversation-tool-changes-2026-07-01
```